`claude remote-control` starts Claude Code's Remote Control server mode, which serves local sessions to claude.ai/code and the Claude mobile app. When one of the sessions it serves crashes, send that session a message from a connected device and Claude Code serves it again. This recovery requires Claude Code v2.1.238 or later. It does not apply when the server was started with `--spawn=session`, `--continue`, or `--session-id`; in those cases the server exits and you have to restart it.